A developer who wants the Messages API, Agent Skills, code execution and beta features, but wants to reach them from an AWS account, is describing Claude Platform on AWS. In this arrangement, AWS handles authentication (SigV4 or API key), IAM-based control over access, and the AWS Marketplace billing link. The platform itself is run by Anthropic, not by AWS.